**User double-clicks Send, second call gets `thread_continue_in_flight`. Must I throw the thread away?**

You don't have to. This 400 from message threads, the beta `thread` field on the Claude Messages API (header `message-threads-2026-08-12`), points at another request on the same thread, and it leaves two options.

One is to wait for that other request and then send your continue request with its response `id` as `previous_message_id`. If that request streams, use the `id` only after `message_stop`. The other is to replay: send the full conversation, with `system` and `tools`, in a new request with `"thread": {"type": "create"}`. The rejected call used no tokens and didn't change the thread.